**Briefing for estimators: how a quoted date can mislead**

In the Claude for Manufacturing plugin, the quote-build skill's reference file `date-and-load.md` treats a wrong delivery date as enough to spoil a correctly priced quote, since the date is frequently what the customer cares about. It says an unachievable date loses a customer twice: when the job is late, and when the customer recalls it during the next RFQ (request for quotation). The file describes several ways a date can look safer than it is.

One is a forgotten constraint. Outside processing lead time is easy to overlook and is often the real limit. Black oxide at five working days a lot costs a week that the machines cannot recover.

Another is an unchecked date. With no planning or schedule export, Claude quotes a lead time with an explicit caveat, such as the file's sample:

> "Lead time quoted at 8 weeks from receipt of order, based on the routing and normal material lead time. This has not been checked against current shop load — no schedule export was available. Confirm with scheduling before release."

The omission must never be silent, because a quote lacking a date caveat reads as checked.

Old data is a third. A stale export has missed everything booked since it was refreshed, so Claude reports load as of that last refresh. The file cites the plugin's shared `absent-is-not-zero.md` in calling a stale figure shown as current the worst available outcome.

Last is a generated schedule. The file holds that an optimal shop schedule is a constraint-optimisation problem and that a language model will produce a plausible answer that quietly violates constraints. It rates that as worse than nothing because it looks authoritative, so the skill leaves schedule optimisation out.